**Q: Quick breakdown, please. How many models per family get on-demand compaction on Google Cloud and Anthropic-hosted Foundry?**

There are 17 in total, and the split is the same on Claude Models on Google Cloud (Anthropic managed), Claude Models on Google Cloud (Google managed) and Microsoft Foundry (hosted on Anthropic):

- Fable, three: Claude Fable 5.2, 5.1 and 5
- Mythos, three: Claude Mythos 5.2, 5.1 and 5
- Opus, six: Claude Opus 5.6, 5.5, 5, 4.8, 4.7 and 4.6
- Sonnet, four: Claude Sonnet 5.6, 5.5, 5 and 4.6
- Haiku, one: Claude Haiku 5.5

On-demand compaction, which lets your application request a summary to replace earlier messages, is in beta on the Messages API and requires the `compact-2026-09-04` header. Microsoft Foundry (hosted on Azure) has a different, shorter list.